On Amazon Bedrock and Google Cloud's Agent Platform, Claude Code can switch to a fallback model in two situations: a startup check finds that your default model is unavailable, or your account loses access to that model partway through a session. Running `/model` catches this switch, because the command lets you confirm which model the session is on.